**Q: I'm new to running our Claude apps gateway. Where in the config do I put `CLAUDE_STREAM_IDLE_TIMEOUT_MS` so that developers' Claude Code picks it up?**

It goes in `gateway.yaml`, the file the gateway reads at boot, as an `env` entry inside a policy under `managed.policies`. Add the entry to each policy that already delivers Claude Code settings to the developers you want to cover. If several policies serve those developers, edit each one.

Within a policy, place `env` under the `code`, `cli`, or `settings` key that the policy already has. If no policy delivers settings yet, be careful: by default, the first one turns off most MDM and `managed-settings.json` settings. After editing, restart the gateway, then have developers restart Claude Code.